For wflow.com documents that are in the "Sent to ERP" (`SentToERP`) state, Claude can produce a PDF of the event history and add it to each document, where it appears as a regular attachment. The PDF is generated by way of the wflow MCP. This job belongs to `audit-trail`, one of the skills in the Wflow plugin listed in the Claude marketplace.